**Q: Our team handles contacts and mailing lists in Loops, and I've been eyeing the Loops plugin for Claude. My understanding is that it goes past contact management, and that it can send transactional emails too. Have I got that right?**

Yes. According to its Claude marketplace listing, the Loops plugin lets you manage contacts and mailing lists, send transactional emails, and work with events, all from within Claude. Those named tasks are not the full extent of the claim. The listing adds that you can "access everything else available through the Loops API," so the scope it describes is what the Loops API offers, with contacts, mailing lists, transactional emails and events given as the specific examples.